A finance clerk wants managers to sign off on travel expenses straight from Zoom Team Chat and asks a developer what such a message should contain.

The message card reference in the partner-built Zoom plugin, in Anthropic's knowledge-work-plugins repository, includes a sample approval-request card. It combines a `head` title, a plain `message`, a `fields` block of key-value details, a `divider` line and an `actions` row of buttons. Approve uses the blue `Primary` style, Reject the red `Danger` style, and View Details the gray `Default` style. Here it is with the fields trimmed to one:

```javascript
{
  "content": {
    "head": { "text": "Expense Approval Required" },
    "body": [
      { "type": "message", "text": "John Doe submitted an expense report" },
      { "type": "fields",
        "items": [{ "key": "Amount", "value": "$500.00" }] },
      { "type": "divider" },
      { "type": "actions", "items": [
        { "text": "Approve", "value": "approve_500", "style": "Primary" },
        { "text": "Reject", "value": "reject_500", "style": "Danger" },
        { "text": "View Details", "value": "details_500", "style": "Default" }
      ] }
    ]
  }
}
```